# Two programs at a ski resort, two ways to start

A ski resort's developer has two Rust binaries that call Claude. One is a short script that drafts the morning snow report and needs no special setup. The other is a guest-messaging service whose startup code chooses the API key itself. He wonders whether both should create their client the same way.

The Anthropic Rust SDK, currently in beta, has an entry point for each case. `Client::from_env()` hands back a ready client for the Claude API, which suits the script:

```rust
let client = Client::from_env()?;
```

`ClientBuilder::from_env()` is for configuring the client in code. Settings such as `api_key()` are chained on, and `build()?` produces the client:

```rust
let client = ClientBuilder::from_env()
    .api_key("my-anthropic-api-key")
    .build()?;
```

The same builder also takes `base_url()` and `credentials()`. Both clients send requests through `client.messages().create(...)`.